A lecturer following a stubborn problem through many rounds notices that the running summary has grown new sections partway through. She wants to know where they came from. From round ESC_ROUND on, the math-proof plugin's siege skill (`/math-proof:siege`) adds four rules for the summary that its judge sub-agent rewrites: (i) Standing results, (ii) Dead ends, (iii) The chain and the missing statement, and (iv) Progress test. The order of work is also fixed. Rule (iii) asks the judge for mathematics of its own, so the judge first writes the summary file with its carried-forward material and (i)–(ii), then works out (iii) and extends the file. The skill's stated reason is that "a message spent only thinking can be cut off and what was not written is lost."